The example workflow for Agent Approval Check, a GitHub Action in anthropics/claude-code-action, listens to two events, `pull_request_target` and `issue_comment`. It grants `contents: read`, `pull-requests: write` and `statuses: write`, and its job carries an `if:` guard before running the action from `@main`.

```yaml
name: agent-approval-check
on:
  pull_request_target:
    types: [opened, synchronize, reopened, ready_for_review]
  issue_comment:
    types: [created]
permissions:
  contents: read
  pull-requests: write
  statuses: write
jobs:
  check:
    if: github.event_name != 'issue_comment' || github.event.issue.pull_request
    runs-on: ubuntu-latest
    steps:
      - uses: anthropics/claude-code-action/agent-approval-check@main
        with:
          required_approvals: 2
          agent_emails: noreply@anthropic.com
          agent_logins: claude[bot],claude-code[bot]
```